Suppose a request tries to rename a Claude Tag Bundle credential (a secret a Bundle holds for an outside service) and change its host list together, and the host list is refused. The new name is not saved either, because a single refused field means that nothing is stored. Fields that the request leaves out keep their current values. These rules belong to the Claude API's beta Update Bundle Credential endpoint, whose optional body parameters are `allowed_hosts`, `auth`, `display_name` and `path_prefixes`.